Being marked legacy does not remove Claude Fable 5.1 from Anthropic's lifecycle tracking. The model remains available with the status Active (legacy), and its retirement comes no sooner than September 1, 2027. A developer who wants to set that standing beside Claude Sonnet 5.6 or Claude Haiku 5.5 needs a single Claude Platform page, since it spans every Claude model. That page is called "Model deprecations" (https://platform.claude.com/docs/en/about-claude/model-deprecations).